Refactoring code and generating documentation are examples of specific tasks that developers can ask Sourcegraph's AI coding assistant Cody to carry out through its custom commands feature. Questions about an entire codebase go to Cody's chat feature, which helps with resolving issues quickly and understanding complex code interactions. Anthropic's case study on Sourcegraph described the Claude 3 model family as integral to both chat and custom commands.